**Closing tips from the doc-coauthoring skill**

Anthropic's doc-coauthoring skill, a workflow for writing documents with Claude, ends with a few tips that Claude gives when it announces the document is complete. The first is to consider linking the co-authoring conversation in an appendix so readers can see how the doc was developed. The second is to use appendices to provide depth without bloating the main doc. The third is to update the doc as feedback is received from real readers.